**Will grow-pipeline make up a phone number or email if it can't find one?**

It is instructed not to. The grow-pipeline skill, part of Anthropic's small-business plugin, sets this as one of its approval gates that must hold: "No fabricated email address, phone number, or competitor fact enters the chain at any step." The rule covers the whole chain, which runs from the market read through the prospect list, the outreach drafts and the CRM log. It applies to competitor facts as well as contact details. An inferred address is a separate case that the skill allows only when it is flagged as inferred and approved apart from verified contacts.